**Any habits for shared Skills that apply whether we're five people or five hundred?**

Anthropic's November 19, 2025 article on creating Skills lists five practices for teams of all sizes. Document the business purpose of each skill. Give each one a clear owner for maintenance and updates. Prepare onboarding materials that show new team members how to implement shared skills. Track which skills deliver the most value so maintenance effort goes there first. Use consistent naming conventions so skills are easy to find. Enterprise customers can also work with Anthropic's customer success team to explore additional deployment options and governance frameworks.